**Q: I like most of what Claude generates for my page, but the fonts are dull. Can I fix just that without shaking up everything else?**

Yes, isolate that one design dimension. The Claude Cookbook guide "Prompting for frontend aesthetics" (October 21, 2025) recommends this when you want to improve one aspect without changing the others. Its example is a typography-only prompt wrapped in `<use_interesting_fonts>` tags, appended after a blank line to the base system prompt that sets the tech stack and output format.

```python
# Shortened: the full prompt also lists fonts, pairings and weight rules
TYPOGRAPHY_PROMPT = """
<use_interesting_fonts>
Typography instantly signals quality. Avoid using boring, generic fonts.
**Never use:** Inter, Roboto, Open Sans, Lato, default system fonts
</use_interesting_fonts>
"""

USER_PROMPT = "Create a SaaS landing page for a project management tool"
generate_html_with_claude(BASE_SYSTEM_PROMPT + "\n\n" + TYPOGRAPHY_PROMPT, USER_PROMPT)
```

`generate_html_with_claude` is the notebook's own Python helper. It streams a reply from `claude-sonnet-5-5`, then saves and opens the HTML. The typography prompt takes the place of the full aesthetics prompt here.